`RawMessage` is a property in the Anthropic C# SDK that holds the raw `HttpResponseMessage` of a Claude API call. It is found on responses obtained with `WithRawResponse`, the prefix that you put before an HTTP method call on a client or service to get at HTTP details. Here `client` is an `AnthropicClient` and `parameters` is a `MessageCreateParams`:

```csharp
var response = await client.WithRawResponse.Messages.Create(parameters);
var httpMessage = response.RawMessage;
```